During an on-call shift, site reliability engineer Kwame sees that a Terraform run returned no role list at all for one of his company's access groups. He must decide whether someone stripped the group of its roles.

The result does not show that. In the `anthropic_rbac_groups` data source of the Anthropic Terraform provider (public beta), `role_ids` lists the RBAC Role IDs attached to an RBAC Group, and a `null` value means role data was temporarily unavailable. It is a different answer from an empty list. The documented response is to retry, which distinguishes `null` from an empty list. A check like this one shows him which groups are affected:

```hcl
data "anthropic_rbac_groups" "all" {}

output "groups_to_retry" {
  value = [for g in data.anthropic_rbac_groups.all.items : g.id if g.role_ids == null]
}
```